Keeping Claude's reasoning apart from its final answer in a streamed Claude API response takes a second check, because both arrive under the same `event.type`. In the Anthropic Python SDK that check is on `event.delta.type`. Answer text sits in `event.delta.text` when the delta is a `text_delta`, and extended thinking text sits in `event.delta.thinking` when it is a `thinking_delta`. The shared event type is `content_block_delta`. Below, `stream` comes from `client.messages.stream` on Claude Sonnet 5.5.

```python
reasoning, answer = "", ""
for event in stream:
    if event.type == "content_block_delta":
        if event.delta.type == "thinking_delta":
            reasoning += event.delta.thinking
        elif event.delta.type == "text_delta":
            answer += event.delta.text
```